Download Plugin Version Archive, in Anthropic's Plugins API for Claude Enterprise organizations, can be called from a shell with curl. The command below sends the `anthropic-version` header and passes the key as a bearer token; the response body is the version's `.zip` archive. `$PLUGIN_ID` is a `plugin_` ID and `$VERSION` is a `pluginver_` ID.

```bash
curl https://api.anthropic.com/v1/organizations/plugins/$PLUGIN_ID/versions/$VERSION/content \
    -H 'anthropic-version: 2026-10-21' \
    -H "Authorization: Bearer $ANTHROPIC_API_KEY"
```